**Producing a spreadsheet when no Office app is open**

A managed-agent session may need to deliver an Excel model while no Office application is open, which means there is no live workbook to drive. The alternative is to work headless and write a `.xlsx` file straight to disk. Anthropic's financial-services GitHub repository covers this case with a skill inside its earnings-reviewer agent plugin, stored at `plugins/agent-plugins/earnings-reviewer/skills/xlsx-author/SKILL.md` and named xlsx-author.